A coding assistant with no web tools and the `auto` permission policy makes a minimal agent for Claude Managed Agents. Two Ruby details deserve attention when writing it. The model ID appears as a Symbol, `:"claude-opus-5-6"`, and the prompt keyword is spelled `system_:` with an underscore at the end. Under `auto`, calls can pause, so the code streaming the session's events has to answer them. The whole definition goes into one call to `client.beta.agents.create`.

```ruby
toolset = {
  type: "agent_toolset_20260401",
  default_config: {permission_policy: {type: "auto"}},
  configs: [
    {name: "web_fetch", enabled: false},
    {name: "web_search", enabled: false}
  ]
}

agent = client.beta.agents.create(
  name: "Coding Assistant",
  model: :"claude-opus-5-6",
  system_: "You are a helpful coding assistant.",
  tools: [toolset]
)
```